**Requests in a session behind our self-hosted Agent Proxy come back with `proxy unavailable: the Anthropic API could not be reached`. Where should I look first?**

Begin on the proxy's machine and confirm that it reaches the Anthropic API. Also check that no device removes headers or query parameters from the traffic. After that, run the diagnostic command as the proxy's account:

```bash
claude self-hosted-agent-proxy doctor
```

Read its `API:` line. If the line passes, contact your Anthropic account team, and if it fails, apply the fix for its message, such as replacing a refused Agent Proxy key or getting the proxy's outbound address allowed. Load is another possible cause: Anthropic can refuse the proxy's calls when sessions send an unusually high number of requests, so stop any session stuck in a loop.